**Where each AWS credential goes when cURL calls Claude on Bedrock**

An access key ID, a secret access key and a session token each have a fixed place in a cURL call to Claude on Amazon Bedrock (`bedrock-runtime`), which authenticates with AWS credentials. The first two travel together as a pair, and the token has a header of its own. The body type is declared as JSON. The signing scheme behind the call is SigV4, which cURL applies through `--aws-sigv4`, as in these options for `us-west-2`:

```bash
--aws-sigv4 "aws:amz:us-west-2:bedrock" \
-u "$AWS_ACCESS_KEY_ID:$AWS_SECRET_ACCESS_KEY" \
-H "x-amz-security-token: $AWS_SESSION_TOKEN" \
-H "content-type: application/json"
```